**`thinking_tokens` excludes progress update notes**

`thinking_tokens` leaves out the notes behind progress updates, even though supported models such as Claude Sonnet 5.5 return those between-tool notes in `thinking` blocks (Claude API beta). The tokens are reported in `usage.output_tokens`. The amount counted there is the note at full length, which is the version Claude wrote, not the one- or two-sentence summary that normally shows in the block.